A stopwatch test on one request convinced the builder of a gardening-advice chat on the Claude API that a change is safe to ship, and a second idea looks good from numbers in his logs. Neither check looked at the answers.

Timing a single request or sizing a change from logs shows seconds only. In a measured latency search, where many changes are weighed on an eval covering the workload, such a change still meets the eval once so that quality is seen too. That happens either inside a combination (a set of changes switched on together) or in the later step that removes each kept change once, where changes that have not yet faced the eval are also added once. Changes sized from logs are not crossed into the combinations, so his log-based idea gets its eval check in that later step.